**Finding the step where a login breaks**

Luis, a freelance developer, is adding sign-in to a client's MCP server. The login fails somewhere, and he has been scattering print statements through the server to guess whether discovery, registration or the token exchange is at fault.

The MCP Inspector can show the steps directly. He adds `--oauth-debug` to the CLI, or to `mcpdo connect`:

```bash
mcp-inspector --cli "$URL" --transport http --oauth-debug --method tools/list
```

Each OAuth step is printed to stderr as it happens, even under `--quiet`. The output includes the metadata URLs and their statuses, the client registration request and response, the authorization URL, and the token request and response. Tokens, codes, verifiers and client secrets are redacted, so Luis sees the sequence of requests without those values.